**Worked example: estimating the cost of a batch summarization job**

A team plans to summarize articles with the Message Batches API, the asynchronous way to submit many Claude Messages requests together. The job will consume 10 million input tokens and produce 2 million output tokens. Batch rates are quoted per MTok (million tokens), so the estimate is 10 times the input rate plus 2 times the output rate. These rates already reflect the batch discount, since batch usage is billed at half of standard API prices.

*Claude Sonnet 5.6, Sonnet 5.5 or Sonnet 5.* Each costs $1 / MTok input and $5 / MTok output. The job comes to $10 + $10 = $20.

*Claude Sonnet 4.6.* The rates are $1.50 / MTok input and $7.50 / MTok output, which gives $15 + $15 = $30.

*Claude Haiku 4.5.* At $0.50 / MTok input and $2.50 / MTok output, the total is $5 + $5 = $10.

*Claude Haiku 5.5.* This model has two tiers, and prompt length decides which applies. If every prompt is 100,000 tokens or shorter, the rates are $0.05 / MTok input and $0.25 / MTok output, so the job costs $0.50 + $0.50 = $1. If every prompt is longer than 100,000 tokens, the rates are $0.25 / MTok input and $1.25 / MTok output, and the job costs $2.50 + $2.50 = $5.

Even at its long-prompt tier, Claude Haiku 5.5 costs half of what Claude Haiku 4.5 does for this workload.